# Troubleshooting scripted Claude Code runs: missing messages and sessions that won't resume

**Symptom: the output isn't in the format my script parses.**
Claude Code's `--output-format` flag controls the format of print mode, the non-interactive mode you enter with `--print` or `-p`. Choose one of its three options: `text`, `json` or `stream-json`.

**Symptom: no `prompt_suggestion` message appears.**
That message carries a predicted next user prompt and is emitted when you pass `--prompt-suggestions`. Check that all three required flags are present: `--print`, `--output-format stream-json` and `--verbose`.

```bash
claude -p --prompt-suggestions --output-format stream-json --verbose "query"
```

If they are, the absence can be normal. The message follows only turns that generate a suggestion, and a very short conversation can yield none.

**Symptom: messages written to stdin aren't acknowledged on stdout.**
Add `--replay-user-messages`, and set both `--input-format stream-json` and `--output-format stream-json`, since the flag requires the pair.

```bash
claude -p --input-format stream-json --output-format stream-json --verbose --replay-user-messages
```

The flag echoes most user messages, which is not a promise to echo every one.

**Symptom: an earlier run can't be resumed.**
Look for `--no-session-persistence` in the original command. This print-mode-only flag skips writing the transcript to disk, and a session run with it cannot be resumed.

```bash
claude -p --no-session-persistence "query"
```

**Symptom: files appear on disk despite `--no-session-persistence`.**
This is expected. The flag omits the transcript, but Claude Code still saves some session files.